# Comparing the three ways a session can name its agent

One reusable agent in Claude Managed Agents can serve many sessions, and each session has to say which agent it runs. In the TypeScript SDK, the `agent` field of `client.beta.sessions.create` does that in one of three forms.

| Form | How it is written | What it expresses |
|---|---|---|
| Bare ID | `agent: agent.id` | The agent, by ID alone |
| ID with version | `agent: { type: "agent", id: agent.id, version: agent.version }` | The agent and a named version |
| Override | the `agent_with_overrides` form | The agent with `model`, `system` or `tools` replaced for this session only |

All three depend on an agent made earlier. The agent object is where `model`, `system` and `tools` are configured, and it is versioned, which is why `client.beta.agents.create` hands back `agent.version` alongside `agent.id`. Creating one takes as little as a `name`, a `model` such as `"claude-opus-5-6"`, and `tools`.

The second form appears in the minimal session call, where `agent` and `environment` are the results of earlier create calls:

```typescript
const session = await client.beta.sessions.create(
  {
    agent: { type: "agent", id: agent.id, version: agent.version },
    environment_id: environment.id,
    async_tools: { type: "enabled" },
  },
);
console.log(session.id, session.status);
```

Consider a service in which one job needs a different system prompt. Creating a new agent while handling that request is the wrong move: agents persist, and `agents.create` belongs in setup, run once, with the returned ID stored for every later `sessions.create`. The override form covers the one-off need, because it changes `system` for that session alone.